**MCP specification revision 2026-07-28**

Revision 2026-07-28 is the version of the Model Context Protocol (MCP) specification that came directly after revision 2025-11-25. Its changelog measures every change against that earlier revision. Among the major changes it recorded were the removal of protocol-level sessions from the Streamable HTTP transport, the removal of the `initialize`/`notifications/initialized` handshake, the addition of the `server/discover` RPC, and a required `resultType` field on all results.